Ruby projects that type-check with Sorbet meet two problems after moving to Claude API SDK v2 (API version `2026-10-21`). The constant `MessageParam::OrHash` no longer exists, and a value typed `Anthropic::MessageParam` can't be a message instance. `OrHash` is now found on each of the user, assistant and system classes separately. For a type that covers all three classes, switch to these names:

```ruby
Anthropic::MessageParam::Variants
Anthropic::Beta::BetaMessageParam::Variants   # beta
```